**Can the server vet my custom tool's calls one by one?**

Yes. In Claude Managed Agents (beta), the server can check every call the agent makes to a custom tool. Claude doesn't execute custom tools, so the second half is up to your application: execute the calls that are allowed and skip the others. To turn the check on, give the tool this setting:

```json
"permission_policy": { "type": "auto" }
```

Java and PHP name the field `permissionPolicy`, and in C# and Go it is `PermissionPolicy`.